A freelance developer has been hired by a chain of veterinary clinics to add "Claude courses finished" to each employee's profile in a scheduling app. She wants to know, before writing any code, whether this client can get that data programmatically at all.

The data comes from the Admin API's enrollments endpoint, which lists who took which course on Claude Academy, Anthropic's site of courses on using Claude. Three conditions decide access:

1. The organization is a Claude Enterprise organization. The endpoint is available to no other kind.
2. The organization doesn't have HIPAA readiness enabled. Enterprise organizations with it enabled can't use the endpoint.
3. The calls use an Enterprise Admin API key with the `read:academy` scope, which the organization's primary owner creates in claude.ai.

If the clinics meet the first two conditions, her next step is to ask the primary owner for that key.